A senior attorney finishing a difficult case is tempted to write "resolved favorably" as his summary and leave it there, even though the other side pushed far harder than he had predicted.

The matter-close skill in the litigation-legal plugin of Anthropic's claude-for-legal repository asks for something more candid. Its lessons step wants two or three sentences answering three questions: what did we get right, what did we misjudge, and was there anything the intake should have flagged earlier?

The skill's reason is that this is the part future counsel will reread, so it asks for honesty. Its own comparison fits his case: "Misjudged likelihood — plaintiff firm was more aggressive than expected" is worth more than "resolved favorably." The lessons go into the final entry appended to the matter's `history.md`.